**Q: Where does a tool's structured output show up in the Claude Agent SDK message stream? I've been digging through assistant messages with no luck.**

Look at the user messages. An assistant message holds the `tool_use` block, which is Claude's call to the tool. Claude Code delivers the tool's structured output on the user message that carries the corresponding `tool_result` block, in a field named `tool_use_result`. That field sits on the message itself, not on the block. In TypeScript, inside your `query()` loop:

```typescript
if (message.type === "user" && Array.isArray(message.message.content)) {
  for (const block of message.message.content) {
    if (block.type === "tool_result") {
      console.log(block.tool_use_id, message.tool_use_result);
    }
  }
}
```

The block's `tool_use_id` tells you which call the output belongs to. For example, the output of `TaskCreate` is where you find a new task's assigned ID.